# Decision guide: where a Claude for Teachers administrator should take a request

A US K-12 school or district that sets up Claude for Teachers gets a free Claude Enterprise organization for its educators. An administrator's needs go to one of three places.

| Need | Where to go |
|---|---|
| Change an admin control | Organization settings |
| Track the organization's usage | Organization settings |
| Ask a question about setup | Claude Support |
| Resolve an issue with the application | Claude Support |
| Get procurement paperwork | Anthropic account team contact, if the district works with one |
| Arrange a security review | Anthropic account team contact, if the district works with one |
| Plan a multi-organization setup | Anthropic account team contact, if the district works with one |

**Begin in Organization settings when the task is configuration or monitoring.** The organization carries the standard Enterprise admin controls, and all of them are collected there. Usage tracking is among them, so an admin can look at usage directly without asking anyone for it. The Help Center's Admin management collection and the article "What is the Enterprise plan?" cover these controls in full.

**Contact Support when the question is about setup.** This is the route for any administrator setting up Claude for Teachers for a school or district, whether or not the district has an account team.

**Use the account contact only if the district has one.** Districts that work with an Anthropic account team have this additional channel for three kinds of request: procurement paperwork, security reviews, and setups that involve multiple organizations. It adds to Support and does not replace it for setup questions.